Same two lookups, opposite conclusions: that is the outcome of a fictional stock question about product MUG-7. The `get_record` tool reports 140 units and weekly sales of 20, 35 and 61, then a 2-week lead time for supplier SUP-2. Thinking only before the first call leads to "stock should last." Thinking after each result notices climbing sales, concludes that 140 units cannot cover two more weeks of that growth, and answers that a sell-out is likely in week two. On Claude Platform, the second pattern is interleaved thinking.